A plugin command that went missing in Claude Desktop after the 2026-12-01 update may have been defined by name in the marketplace's entry for the plugin. Version 18.19841.1 changed the handling of marketplace plugins that lack their own `plugin.json`, and commands defined that way could be absent as a result. Placing the command in the plugin's `commands` folder as a file preserves it.